**Decision guide: common situations with Sisense MCP in Claude**

Sisense MCP is the Claude marketplace connector for Sisense analytics. The cases below cover situations that users and admins may meet.

**Answers arrive as text, with no chart.** Charts and dashboards are meant to render in the conversation as live Sisense visualizations. They use the same engine as Sisense dashboards and can be explored, unlike a static image. That rendering depends on an admin setting: `https://*.claudemcpcontent.com` has to be among Sisense's CORS allowed origins. Without it, users get text only, so an admin should add the entry before people begin using the connector.

**The organization hosts Sisense itself.** "Add to Claude" is not the route in this case, because it works only for Sisense Managed Cloud. A self-hosted customer adds a custom connector that uses its own `/mcp` URL.

**A user does not know what data is available.** The connector can show which data sources the user's account can access. It also supports looking inside a model at the tables and fields and at how they join.

**A user wants to understand a Pulse.** Sisense MCP can check the user's Sisense Pulses and show what fired, the reason and the underlying data. Before running a Pulse on demand, the user should know that its notifications go out if it fires.